`analyze-poptin-popups-and-forms` is one of the two skills included in Pop Ups & Forms - Poptin, a Claude marketplace plugin made by Poptin. The skill reviews the performance and rankings of Poptin popups and embedded forms. It does this using the connected Poptin account. Changes such as renaming or pausing belong to the plugin's other skill, `manage-poptin-popups`.